**Q: Prompt caching vs. preserved thinking on Claude Opus 5.5: do I have to freeze my cache markers to keep the reasoning valid?**

No. Place `cache_control` wherever you need it on each request. Preserved thinking on the Claude API ties every `thinking` block to the `system` prompt, `tools` and messages that preceded it, and an edit to those invalidates the blocks that follow. The check ignores `cache_control` markers entirely, so one that appears, moves or disappears between requests is not an edit. JSON key order is ignored as well, so a different serializer that only reorders keys is safe.

Keep the content under the marker identical, though. Changed interior whitespace, tool-result text or image bytes still count as differences.